Months after a deal closed, an attorney at a biotech supplier was asked why she had accepted a nonstandard liability cap. She could no longer remember the reasoning, and nobody had written it down.

The Commercial Counsel plugin in Anthropic's claude-for-legal repository includes a scheduled agent aimed at that gap, called deal-debrief. By default it runs weekly on Monday. It checks recently signed agreements for playbook deviations, meaning places where the signed terms differ from the team's recorded positions. It then prompts the attorney to log the context while memory is fresh.

With the agent running, a recent concession like hers would surface on the weekly schedule, and she would record the reason soon after signing. Another agent, playbook-monitor, is triggered after each deal-debrief and watches the deviation log for clauses that keep being overridden.